An analyst at a home-internet provider is reviewing a customer complaint and wants everything tied to one interaction: files that were attached, what happened along the way, and the customer's survey. In the Zoom Contact Center API that interaction is an engagement, and the reference bundled with the Zoom plugin for Claude lists each piece as a separate GET beneath the engagement's path:

```
GET /contact_center/engagements/{engagementId}/attachments   ListAttachments
GET /contact_center/engagements/{engagementId}/events        getEngagementEvents
GET /contact_center/engagements/{engagementId}/survey        getEngagementSurvey
```

With one `{engagementId}` in hand, a review tool makes three requests against `https://api.zoom.us/v2` to collect the attachments, the events and the survey.